For a recurring look at Claude Enterprise spend, an admin needs trends: how spend splits by model, who the top consumers are, and where usage is on the rise. The surface that answers these adoption and spend questions is the analytics dashboard, and it is the one to open each time the regular spend review comes around.